**Q: As I read it, having Maia learn a company's business terminology was still on Matillion's roadmap when Anthropic wrote up the case study. Have I got that right?**

That's correct; it was described as a plan. Matillion intended to expand Maia, its Claude-powered AI assistant, to capture semantic information from data catalogs, existing pipelines and documentation. The goal was for Maia to learn each customer's data landscape and business terminology, for instance which of a database's revenue fields are the true source of truth in a given business context. Julian Wiffen, Matillion's Chief of AI and Data Science, said: "Capturing these types of semantic detail and having Maia use them efficiently is our next challenge." He added that "Anthropic's models will be key to that."